**TODO(workshop-3): the filing analyst's roster and skill**

TODO(workshop-3) is the stub in `src/lib/provision.ts` where participants in Anthropic's Research Desk workshop define the filing analyst agent. The analyst receives two things: a multiagent coordinator roster and an attached skill, the edgartools skill. The roster names the two specialist agents plus the entry shown below. What the stub teaches about Claude Managed Agents is put this way: "Sub-agents are agents; the coordinator just lists them".

```ts
{ type: "self" }
```